**Q: I installed a mod from a second terminal window, but the Claude Code session I already had open isn't showing it. Did the install fail?**

There's one more step to take before concluding that. A mod is a Claude Code plugin, and when you install or update one from your shell while a session is open, you load it by running a command in that session.

For example, after installing the plugin `token-chart` from the marketplace `your-org` in your shell:

```
claude plugin install token-chart@your-org
```

switch to the open Claude Code session and run:

```
/reload-plugins
```

The same command applies after you update a mod from the shell.